**Decision guide: is your image a file or a link?**

Claude models accept images as input in the Claude API. One request can carry a picture together with a written prompt, which suits vision tasks such as describing a photo or writing a poem about it. Before you build that request in Python, check where the picture is. The Claude Cookbook tutorial "Getting started - how to pass images into Claude" (March 3, 2024) works through both cases with the Anthropic Python SDK.

**The image is on disk.** Read it in binary mode and convert the bytes to base64, an encoding that represents binary data as text. The final `.decode("utf-8")` gives you a string.

```python
import base64

with open("../images/sunset.jpeg", "rb") as image_file:
    binary_data = image_file.read()
image_string = base64.b64encode(binary_data).decode("utf-8")
```

**You have only a URL.** Download the picture yourself with `httpx`, following redirects, and encode the body of the HTTP response in the same way. Here `IMAGE_URL` holds the address.

```python
import base64
import httpx

image_response = httpx.get(IMAGE_URL, follow_redirects=True)
image_response.raise_for_status()
image_string = base64.b64encode(image_response.content).decode("utf-8")
```

**Where the paths meet.** In the tutorial, the choice changes only how you get the bytes. Both routes end with a base64 string, and both put it in the `data` field of the same image block, shown here for a JPEG:

```python
{"type": "image", "source": {"type": "base64", "media_type": "image/jpeg", "data": image_string}}
```

The tutorial uses a sunset photo for the file case and a picture of Machu Picchu for the URL case.